**What to do before, and when, you contact support about fallback credit**

Suppose that a Claude model refused a request, you retried on another model with the credit token from the refusal, and the token wasn't redeemed. The feature involved is fallback credit, a Claude Platform beta that uses the `fallback-credit-2026-07-01` header. Two checks may settle the matter before a ticket is needed.

**Step 1: rule out the temporary case.** Look at the status and message. A 529 `overloaded_error` with this text means only that the token can't be verified at the moment:

```text
fallback_credit_token: redemption temporarily unavailable
```

Hold on to the token and submit the unchanged request again before the 5 minutes run out. The other token errors are 400 `invalid_request_error` responses, and each has its own fix.

**Step 2: have the API name the cause.** In a test, send the token with `mode: "best_effort"`, then read `reason` in the response. When `usage.fallback_credit.status` is `not_applied`, `reason` identifies the check that failed. Plan for the charge, because this test request is billed.

**Step 3: write the ticket.** A redemption problem spans two calls, so give support both request IDs:

```text
Subject: fallback credit token not redeemed
Request ID of the refusal: <first ID>
Request ID of the retry:   <second ID>
```

A message that includes only the retry's ID is missing half of what support should receive.